Copying Python's credential option names into Ruby goes wrong in one place when targeting Claude Platform on AWS. The AWS secret key that pairs with an access key for SigV4 (Signature Version 4) signing is called `aws_secret_key` in Python, but the Ruby SDK names it `aws_secret_access_key`. Two gems are involved in the setup, added with `gem install anthropic aws-sdk-core`, and the beta client that receives the option is `Anthropic::AWSClient`.